**I'm writing the file picker for a "let Claude analyze this" button. A colleague says the sandbox only takes CSV. True?**

CSV is just one of the options. The Python environment in the Claude API's code execution tool can process many kinds of files uploaded through the Files API, among them:

- Data formats: CSV, Excel (`.xlsx` and `.xls`), JSON and XML
- Images: JPEG, PNG, GIF and WebP
- Text files: `.txt`, `.md`, `.py` and others

Your picker can offer all of these. Whichever type the user chooses, the flow is identical: upload through the Files API, reference the file ID in a `container_upload` content block of the user message, and include the code execution tool in the request.